**My worker restarts on every deploy. The Claude SDK's thread helper persists the conversation somewhere, so I'm fine, aren't I?**

No. The SDK thread helper for message threads, a beta Messages API feature, holds the full conversation in memory only, for as long as the helper object exists (in Python, the object returned by `client.beta.messages.thread(...)`). It saves that copy nowhere else, so a restart loses it.

The server-side thread is no substitute either, since you should expect it to expire 5 minutes after the last response the API stored. If a conversation has to outlive your process, record every message yourself so that you can resend the full conversation in a new create request.